An Owner at a research institute on an Enterprise plan gets a complaint: a scientist can't share a Claude Science chat in which Claude ran code. The scientist points out that no connector was involved.

On Team and Enterprise plans, sharing a chat in which Claude ran code needs three settings on in **Organization settings > Data and privacy** (claude.ai/admin-settings/data-privacy-controls):

* **Share chats**
* **Share chats that use connectors**, which is required even when the chat used no connector
* **Share cloud sessions**

The Owner confirms that all three are on. If the scientist also wants to send the chat to someone outside the organization, a fourth setting, **Share chats externally**, must be on as well. That one is off by default.